Managing Zoom IM directory groups through the Zoom API involves five group-level operations, and the Zoom plugin in Anthropic's knowledge-work-plugins repository assigns a granular OAuth scope to each in its scopes reference. The `:admin` forms are shown below, and a `:master` form is listed for every one as well.

| Operation | Scope |
|---|---|
| Create a group | `contact_group:write:group:admin` |
| Retrieve a group | `contact_group:read:group:admin` |
| Update a group | `contact_group:update:group:admin` |
| Delete a group | `contact_group:delete:group:admin` |
| List groups | `contact_group:read:list_groups:admin` |

Listing uses the plural `list_groups`, while the other four use `group`.